**I'm thinking of downgrading my Claude plan and still have two Fable resets left. Will they come with me? Or could I give them to a friend or cash them out?**

None of those options works. A Fable limit reset from the Claude Fable 5.2 launch offers gives back usage spent on Fable models, and an unused one is no longer available once you cancel or downgrade. If you want the benefit, use your resets before changing plans; you can use one at any time before it expires. Resets can't be transferred to another person and have no cash value. They may also be removed for fraud, abuse, or violation of Anthropic's terms.